**Engineering log: a database migration agent on Claude Fable 5.2**

*An illustrative log. Effort is the Claude parameter that sets how many tokens the model spends on a response.*

**Monday.** Our Claude Fable 5.1 config is still in the repository. I am ignoring its effort value, because the recommendation for Claude Fable 5.2 is a fresh effort sweep on our own evals. The baseline is `high`, the level where most of the capability gain is already present.

**Tuesday.** Looked at whether `xhigh` fits. It is aimed at long-horizon work: agentic and coding tasks running past 30 minutes with token budgets in the millions. The schema rewrite matches that description. Still, gains above `high` are uneven and task-dependent on this model, so we adopt `xhigh` only if the sweep shows a measured improvement. Noted for the fallback path: Claude 4.7 and later models support `xhigh`, but Claude Opus 4.6, Claude Sonnet 4.6 and Claude Mythos Preview do not.

**Wednesday.** A session has easy stretches, such as renaming columns, where `medium` or `low` is acceptable if evals show quality holds. Claude Fable 5.2 can change level partway through a conversation using per-message effort, set with a per-message `output_config`, and the prompt cache is preserved. Claude Mythos 5.2 and Claude Opus 5.6 offer it too. It works on supported platforms only, so I need to confirm ours.

**Thursday.** The reviewers find the agent's status reports too long and asked me to lower effort. That is the wrong tool. On Claude Fable 5.2 and Claude Mythos 5.2, effort barely changes how long replies are. Length and tone are changed through the prompt, so I added an instruction asking for brief, plain reports.